Should a handler send the next message when a Claude Managed Agents session goes idle? That depends on why it idled. A session paused at its budget answers any further `user.message` with a 400, and nothing resumes it except a change to the budget or its removal. Neither the thin `session.status_idled` webhook payload nor a retrieved session object reveals the cause. The answer is in the session's event list: take the most recent `session.status_idle` event and inspect `stop_reason`, where the budget case appears as `budget_reached`.